**Q: I administer our HubSpot. Which call properties does the crm-autopilot log-call example set, and what gets associated with the activity?**

The log-call example for crm-autopilot, a skill in Anthropic's small-business plugin, writes a HubSpot call activity with four properties. Its sample values are:

- `hs_call_title`: the meeting title, "Acme — technical deep dive"
- `hs_call_body`: "Meeting held; notes to be added.", a placeholder used because the calendar event had no description
- `hs_call_duration`: 30 min
- `hs_timestamp`: the meeting time, 10:00am today

The activity is associated with the deal, Acme Q2 Expansion, and with multiple contacts. Those include the existing contact, Sarah Lin, and Ben Rivera, whose contact was newly created earlier in the same run.